# Lab exercise: inspecting one MCP tunnel on two platforms

**Setting.** A Claude Enterprise MCP tunnel has a Helm install and a Docker Compose install. In each, a tunnel client connects to Anthropic and a proxy sends requests to MCP servers according to routes.

**Part 1: Docker Compose**

1. In the deployment directory, list the names under `servers` in `config/tunnel-client.yaml`, then the routes in `config/mcp-proxy.yaml`. Add a route for any name that lacks one; this is the fix when the proxy's log shows `no route for host`.
2. Apply the change. Editing the file is only half of the fix.
3. Make a tool call and find `connection from a non-loopback address` in the proxy's log. Compose produces it once per request. Record `peer_addr`: the warning is expected if that is the `tunnel-client` container's address.

**Part 2: Helm**

1. For a new pod, read startup errors in its `check` container.
2. Search the proxy's log for the same non-loopback warning. Here it shows that a peer other than the pod's tunnel client connected. Verify this value, and verify that your network plugin enforces NetworkPolicy:

```yaml
networkPolicy:
  ingress:
    enabled: true
```

**Part 3: Both installs**

1. If the proxy logged `refused inner TLS handshake`, set the line's `tunnel_domain` beside the tunnel's page in claude.ai. Where the two disagree, correct the wrong tunnel domain or ID.
2. Check the tunnel client's log for `exceeds limit 100`, which signals too many routes. Write down which remedy fits your organization: removing routes, moving some to another tunnel, or asking your Anthropic account team about the route limit.